**Q: My understanding is that Agent Skills is now an open standard, not just a format for Anthropic's own products. Is that right?**

Yes. In an update dated December 18, 2025, Anthropic said it had published Agent Skills, its format for folders of instructions, scripts, and resources that Claude loads when needed, as an open standard for cross-platform portability.

That update covered two other additions as well. Anthropic added organization-wide management for skills, and it added a directory featuring skills built by partners. So the December 18, 2025 update brought three things in total: organization-wide management, the partner-built skills directory, and the open standard.